**Cloning over SSH on a self-hosted runner**

Repository addresses reach a Claude Code self-hosted runner as HTTPS, which is a problem if your git server takes only SSH connections or the machine running the runner holds only an SSH key. The runner can translate the address, so that `https://github.com/owner/repo` is cloned as `git@github.com:owner/repo`. The flag that does this is `--git-ssh-rewrite <host>`, and for that example you pass `--git-ssh-rewrite github.com`. Set up SSH so that it connects with no prompt. Runners are part of self-hosted environments, a public beta for Team and Enterprise plans that runs cloud sessions in your own network.